A budget update is the only exit from `budget_reached`, the stop reason of a Claude Managed Agents session paused at its spend cap. Either changing the cap or removing the budget makes the paused work continue automatically. Events cannot do this. A `user.message`, or anything else that would start new work, gets a 400 that names the accepted settle events (the ones that resolve work already in progress), and those do not resume the session either.